A retired teacher named Mr. Tan types a long, loose description of the home he hopes to rent in Singapore. His worry is that his words will be misread somewhere along the way and he'll be shown the wrong places without knowing why.

The ANJU Singapore Property Search plugin, which searches homes on ANJU (anjuspace.com), teaches Claude a set order for handling such a request. First choice is ANJU's own search filters, which Claude sets from what Mr. Tan asked for. Plain-words search, where the request goes in as ordinary text, is reserved for cases the filters can't express.

The plugin also teaches Claude to show how ANJU read the request. Mr. Tan can look at that reading and see whether it matches the home he meant.